An identity engineer configured Claude Desktop so that employees reach Vertex through Workforce Identity rather than Google sign-in. His configuration never names that method outright, and he wants it to keep meaning the same thing.

His setup has `inferenceCredentialKind: "interactive"`, sets `inferenceVertexWorkforceAudience`, and has no `inferenceVertexOAuthClientId`. Claude Desktop v1.40609.0 (2026-08-27) made `interactive` the Vertex AI credential kind for Google sign-in, and it stated that this particular combination would still be read as Workforce Identity only until October 7, 2026. After that date the same configuration means Google sign-in. Since Workforce Identity is what he intends, he should state it explicitly by changing `inferenceCredentialKind` from `interactive` to `workforce`.